**Writing error handling for the plugin setting removal call. Any endpoint-specific error codes, and where do I read them?**

The Remove Plugin Installation Setting endpoint of the Claude Plugins API (`DELETE /v1/organizations/plugins/{plugin_id}/installation_settings/{target}`, for Claude Enterprise organizations without HIPAA readiness enabled) can return the code `sandbox_egress_restricted`, which comes with HTTP status 403. Read it from `error.details.error_code` in the response body. The endpoint can also return the general HTTP errors that any method can. Two statuses deserve their own branches: 404, returned when the target has no setting of its own or the Plugin is member-owned, and `503` with `x-should-retry: true`, which can follow simultaneous installation-setting writes for one Plugin and calls for a retry after a second or two.